`none` is the retention mode that an Amazon Bedrock account with zero data retention (ZDR) for end customers is set to. Its effect is that Bedrock blocks any model that would store requests or responses. On the `bedrock-runtime` endpoint, this command sets it, while `bedrock-mantle` has a setting of its own:

```bash
aws bedrock put-account-data-retention --mode none --region us-east-1
```

Check the models you use before running it. An account or project that serves Claude Fable must keep its mode, because `none` can block Claude Fable; contact your Anthropic account team in that case.